`platform_federation_rule_updated` is the activity type that the Claude API's compliance endpoint `GET /v1/compliance/activities` returns for an update to an OIDC federation rule. It carries `federation_rule_id` and an optional `updates` array. Each entry in the array has `type`, `current_value` and `previous_value`. The entry's `type` names the changed field: `applies_to_all_workspaces`, `attributes`, `description`, `match_audience`, `match_claims`, `match_condition`, `match_subject_prefix`, `name`, `oauth_scope`, `target_id`, `target_lookup_attr`, `target_type`, `token_lifetime_seconds`, `unspecified` or `workspace_id`.